Converting finished notes into a polished document, or building a deck with a slide template, is well-scoped work with a clear brief. For such tasks Anthropic says Claude Sonnet 5.5 beats Claude Opus 5.5 on both speed and cost. That holds less well as the effort setting rises, since the per-task cost of the two models then comes close. Reaching for the Extra high or Max effort level on Sonnet 5.5 is the point at which Anthropic suggests considering Opus 5.5 instead.